**The `srt-sandbox` account and `BUILTIN\Users` in Anthropic Sandbox Runtime (srt)**

In the alpha Windows implementation of Anthropic Sandbox Runtime (srt), sandboxed commands run as a dedicated account named `srt-sandbox`. That account is a member of `BUILTIN\Users`. An ordinary token for it would therefore be able to write anywhere `Users` or `Authenticated Users` hold write access, no matter what the `filesystem.allowWrite` setting lists. Such places include directories created under `C:\`, trees on data drives, and `PATH` directories outside `Program Files`. To remove those group-held write rights, srt launches the sandboxed process under a write-restricted token.